**Does split metadata only move endpoint URLs?**

*I've assumed our issuer stays at `https://sso.example.corp:8443` and just the token URL gets a tunnel hostname. Other internal apps trust that issuer.*

That assumption is wrong. Split metadata, the Claude Enterprise method that edits OAuth metadata so Claude reaches a private authorization server through an MCP tunnel, also replaces `issuer`. The new value is the tunnel hostname of the authorization server's route, for example `https://auth.abc123.tunnel.anthropic.com`. Go through every other application that validates `issuer` before you make the edit. The MCP server needs attention too: when your authorization server writes `issuer` into its tokens, configure the MCP server to accept the old value and the new one. **Tunnel OAuth configuration** is the alternative that leaves the documents as they are.